Authenticating the Anthropic Terraform provider with an API key or Admin API key can be done through the environment: `ANTHROPIC_API_KEY` carries the key, and `ANTHROPIC_AWS_API_KEY` does so when `platform` is `aws`. The key can instead go in the provider block, though not together with `auth_token` or `profile`, and not on the `google_cloud` or `bedrock` platforms. The block argument for it, marked sensitive, is `api_key`.